Delivery is not a reason to drop an outcome. Take a Claude Managed Agents (beta) scheduled deployment whose agent builds a dataset every night and then posts it somewhere, or one that prepares a PR or a report and emails it. The final step reaches outside the session, but each run has still produced an artifact. That differs from ticket-closing work, which leaves nothing to score and opens with `user.message`. For the artifact-producing runs, `initial_events` starts with `user.define_outcome`.